List projects and List project attachments, two Compliance API endpoints for Claude Enterprise organizations, each return results in a defined order. Projects are sorted by creation date ascending. Attachments are sorted by `created_at` ascending, and ties are broken by `id`. One exception applies to a project in the new projects experience, in which Claude runs the work in remote sessions: its attachments are sorted by file path instead of `created_at`.